**Preparing a terminal for one pane per teammate**

Giving each teammate in an experimental Claude Code agent team its own pane takes one of two setups, matching where you'll run Claude Code. One route is tmux from your system's package manager. The other is iTerm2 with its Python API switched on under Settings > General > Magic > Enable Python API, plus the `it2` command-line tool. Should a setup prompt for that tool appear in iTerm2, the panes open in your iTerm2 window once you select **Install it2 now**.